`/privacy-legal:customize` is a skill in the privacy-legal plugin of Anthropic's GitHub repository anthropics/claude-for-legal. It lets a user change one thing in their privacy practice profile, the stored configuration that the plugin builds during its cold-start interview, without repeating that whole interview and without editing YAML by hand. The skill's name is `customize`, and its argument is either a section name or a description of the desired change, as its hint shows:

```
argument-hint: "[section name, or describe what you want to change]"
```